Image support in the MCP connector, the beta feature that lets the Claude Messages API call remote Model Context Protocol (MCP) servers, is switched on by the `mcp-client-2026-11-21` beta header. With it, when a tool returns a chart or screenshot, Claude sees the image and the response carries it, except where the API leaves the image out. It must be the request's single MCP beta header, since pairing it with a second `mcp-client` header returns a 400 error. Images reach Claude before application code can examine them, so the server has to be trusted.